**Reverted Opus 4.6 from adaptive thinking to `budget_tokens`. Same prompt, but the next call missed the cache. Bug?**

No, that miss is expected. The Claude API treats thinking settings as part of the cached prompt, so identical message text isn't enough for a prompt cache hit once those settings change. When you roll back on Claude Opus 4.6 or Claude Sonnet 4.6 from adaptive thinking (`thinking.type` of `"adaptive"`) to extended thinking (`"enabled"` with a fixed `budget_tokens` budget), the first request with the restored budget misses the cache.

The same thing happens in the other direction. The first request after you replace a budget with adaptive thinking also misses, for the same reason.